**Locating the directory that freezes `claude doctor` or `claude update`**

If either command hangs on a Claude Code release older than v2.1.214, the thing to look for is a directory where a shell configuration file should be. A missing file is harmless here, so paths reported as `No such file or directory` can be ruled out. The path you want is the one whose listing line begins with the letter `d`. To list all the candidate paths in one step, run `ls -ld` over them:

```bash
ls -ld ~/.zshrc ~/.bashrc ~/.bash_profile ~/.bash_login ~/.profile ~/.config/fish/config.fish
```